A climate researcher's Python notebook stops at its third cell with a `TypeError`. The cell lists Claude models with a beta header, and the `anthropic` package was recently upgraded to 2.0.0, the first Python SDK version to use Claude API version `2026-10-21`.

In that version, `client.models.retrieve()` and `client.models.list()` no longer take `betas`. Passing it is a `TypeError`, and a type checker flags the call before it ever runs. The `anthropic.types.ModelListParams` type has lost its `betas` key too. The same methods on `client.beta.models` are the way to send beta headers:

```python
# Before
page = client.models.list(betas=[beta])

# After
page = client.beta.models.list(betas=[beta])
```

Models returned by the beta methods are `BetaModelInfo` objects, not `ModelInfo`.